**Q: Reviewing a PR that scripts the CA for a Claude MCP tunnel. It has two `-addext` flags. Is one missing compared with the quickstart?**

Yes, the quickstart for MCP tunnels (research preview on Claude Platform) passes three. Compare the PR with its macOS/Linux command:

```bash
openssl req -x509 -newkey rsa:2048 -nodes \
  -keyout data/ca.key -out data/ca.crt \
  -days 3650 -subj "/CN=mcp-tunnel-ca" \
  -addext "basicConstraints=critical,CA:TRUE" \
  -addext "keyUsage=critical,keyCertSign,cRLSign" \
  -addext "subjectKeyIdentifier=hash"
```

This single invocation produces the certificate authority's RSA 2048 key in `data/ca.key` and its certificate in `data/ca.crt`, valid for 3650 days with the common name `mcp-tunnel-ca`. The extensions to look for are `basicConstraints`, `keyUsage` and `subjectKeyIdentifier`. The quickstart requires OpenSSL 1.1.1 or later.